# Design note: handling the Delete Session response

**Context.** Our test suite creates Managed Agents sessions on the Claude API and removes them when a run ends. Removal uses the beta endpoint `DELETE /v1/sessions/{session_id}`, whose one path parameter, the string `session_id`, selects the session. This note settles how the cleanup code interprets the reply.

**Response shape.** The call returns a `BetaManagedAgentsDeletedSession` object, which confirms that a session was permanently deleted. On success the status is HTTP 200 and the body looks like this:

```json
{
  "id": "sesn_011CZkZAtmR3yMPDzynEDxu7",
  "session_id": "sesn_011CZkZAtmR3yMPDzynEDxu7",
  "type": "session_deleted"
}
```

Those three fields make up the object: `type`, `session_id` and `id`.

**Decision 1: treat `type` as the confirmation marker.** Its value in this object is always `"session_deleted"`. The cleanup code marks a session as removed when the status is 200 and `type` has that value.

**Decision 2: read `session_id`, never `id`.** The two fields repeat the same session ID in the body above, so either one yields the right string there. However, `id` is deprecated, and `session_id` is its designated replacement. Our internal record of the response has no `id` field at all, which keeps new code from depending on it.

**Decision 3: compare the reply with the request.** Since `session_id` holds the ID of the deleted session, the code checks that it equals the ID placed in the URL and writes it to the run's log.

**Decision 4: delete only what the run created.** Because the deletion is permanent, the cleanup step draws IDs only from the list built during the same test run.